When a model swap in a Claude app comes in under the incumbent's cost but stays within the margin registered beforehand, it fails. It also fails to count if the saving was computed on a pricing basis other than the stated one, for example flat accounting where cache-adjusted was declared. What passes is a result strictly cheaper beyond the registered margin at the stated basis. This test is the cost-margin gate, one of three adoption gates in an eval-driven cost-reduction search.